Victor, a platform administrator, is writing a hook that logs tool use across his team's Claude Code sessions, along with allow and deny rules for each tool. He has entries for `Bash`, `Edit`, and `WebSearch`, but he can't work out what string to use for the advisor, and his guesses never match anything.

There is no string to find. Claude Code's built-in tools have names that serve as the exact strings in permission rules and hook matchers. The advisor tool is different: it is a server tool, meaning the API runs it, and Claude Code doesn't implement it. As a result it has no name that can be referenced in a permission rule or a hook matcher. Victor should leave the advisor tool out of those lists and keep his entries to tools that have names.